**Variables or flags: telling `ant` the project and workspace**

There are two ways to give the `ant` CLI (1.43.0 or later) the project and workspace for Claude Models on Google Cloud (Anthropic managed). A shell can export `ANTHROPIC_GOOGLE_CLOUD_PROJECT` and `ANTHROPIC_GOOGLE_CLOUD_WORKSPACE_ID`, or a command can carry `--google-cloud-project` and `--google-cloud-workspace-id`. Either way, credentials come from Google. A developer used to running `ant auth login` skips it here, as it has no role on this platform, and signs in with `gcloud auth application-default login`.